When parallel text boxes on a slide turn out to have different font sizes, the larger size wins as long as the content fits; if it does not fit, the smaller size is applied consistently. Mismatches are found by picking out the boxes that share a hierarchy level and checking the size in each, and a single outlier means the whole group is adjusted to match. The formatting standards of the pitch-deck skill, in the Pitch Agent plugin of Anthropic's anthropics/financial-services repository, call this the verification process for font consistency.